A drop from 180,000 input tokens to 23,000 within a single Claude Messages API response illustrates what threshold compaction (beta `compact-2026-01-12`, summarization at a token trigger) can do. The larger figure belongs to the `compaction` iteration, the smaller to the `message` iteration after it. To learn the effective context size that remains once the summary is in place, read the token counts of the final entry in `usage.iterations`.